**Q: What does `@anthropic-ai/sandbox-runtime` add over the sandbox Claude Code already has? Is it stable?**

The isolation technology is identical: Seatbelt on macOS or bubblewrap on Linux and WSL2, as used by Claude Code's built-in Bash sandbox. What changes is the scope. The package wraps a whole process, so when Claude Code is launched through it, the session's tools, hooks, and MCP servers are constrained along with shell commands. The built-in sandbox reaches only the commands. As for stability, the sandbox runtime is a beta research preview, and the format of its configuration may change as the package evolves.